**ZDR and CMEK together: what's the catch?**

The catch is which workspaces can hold a key. On Claude Platform, you can attach a customer-managed encryption key (CMEK) to only two kinds of workspace: one set to **Standard data retention**, which is 30 days, or one that uses Enterprise Frontier Safeguards, a beta feature. That limit is what changes for zero data retention (ZDR) under CMEK. A workspace that meets neither condition can't have a key attached. If ZDR is part of your setup, check every workspace you intend to protect against those two conditions before you plan the CMEK rollout.